A volunteer coordinator at a food bank, Dele, needs more than a mockup. Volunteers have to sign in, their shifts have to be stored somewhere, and the whole thing should live at the food bank's own web address. He wonders whether describing the idea to Claude could end in something people can actually open and use.

According to its Claude marketplace listing, Replit's MCP server is built for that outcome. The listing says the server is powered by Replit Agent and transforms prompts into live, deployed apps, complete with databases, authentication, and custom domains. Each of Dele's needs matches one item on that list. Stored shifts call for a database, volunteer sign-in is authentication, and the food bank's own address is a custom domain. By Replit's description, the input is a prompt and the result is an app that is deployed and running.